Before any code for a new agent tool gets written, Anthropic's single-agent-loop-kit asks the builder to describe that tool on paper. The kit is a starter kit for turning subagents into skills and tools inside one main agent, and the written specification comes ahead of the implementation. The tool's name goes into a heading whose placeholder, `verb_noun`, shows a verb and a noun joined by an underscore. The form used for this lives at `skill/templates/tool_spec.md` in the anthropics/single-agent-loop-kit GitHub repository.